Suppose you want Claude to attempt fixes on pull requests from `renovate[bot]` in a github.com repository, with a $10 spending limit on each one. The following front matter expresses both choices: the bot appears as `"bot:renovate"`, and the number 10 is the per-pull-request limit in dollars.

```markdown
---
name: steward
description: House rules for PR Steward in this repository
user-invocable: false
disable-model-invocation: true
steward:
  bot_authors: ["bot:renovate"]
  max_usd_per_pr: 10
---
```

Commit it to the default branch, beginning on line one of the file that PR Steward uses for these keys, `.claude/skills/steward/SKILL.md`.